**An engineering manual with tiny print, nested tables, and big diagrams keeps failing when I send it to Claude. It's not that many pages. Any tricks?**

Page count isn't the only ceiling. A dense PDF, meaning many small-font pages, complex tables, or heavy graphics, can fill the context window before it reaches the page limit. Requests with large PDFs can also fail short of that limit, and uploading through the Files API doesn't rule this out.

Two things are worth trying. First, split the manual into sections and send them separately. Second, if the file is large, downsample its embedded images. Each page of a PDF is processed as an image, so reducing those images can help.